The four continuation cases for a Claude Enterprise MCP tunnel install tell you what to do after configuring the HTTP forward proxy; take the first that fits. A failed setup runs setup again. A new install started with the add-a-cluster or add-a-host steps resumes them. Any other new install follows the Helm or Docker Compose setup, from the start or from where it stopped. A running stack applies the change. The failed setup, once it passes, and the running stack continue by revoking any setup token, checking the tunnel's certificate authorities and running the tunnel client's `doctor` check.